It's late afternoon, and Omar's draft pull request has a merge conflict and a red test. He'd like Claude to take a pass at both before he marks it ready, but nothing has happened since he opened it.

His repository has PR Steward set to **Manual (@claude steward)**. PR Steward pushes commits to pull requests and attempts to fix failing checks and resolve merge conflicts, and under this setting it starts when a person with write access asks. Omar has write access, so he can do either of two things. He can post this comment:

```text
@claude steward
```

Or he can add the `claude-pr-steward-watching` label. Both work on a draft like his. Drafts are the exception, though: the comment and the label don't start PR Steward on the other pull requests that it skips.